# Questions and answers: what the Enterprise Admin Console's Claude Code JSON can turn on or off

**Can the JSON on the console's Claude Code page start OpenTelemetry export?**
No. Export begins when you fill in **OTLP endpoint** on the **Telemetry & updates** page. In the JSON's `env` block, Claude Code accepts `CLAUDE_CODE_ENABLE_TELEMETRY` and the `OTEL_LOG_` variables only as `0` or `false`, which switches off OpenTelemetry or some of its logging.

**Can the exported data include the computer's name?**
Yes. `OTEL_RESOURCE_INCLUDE_HOST` adds it, and Claude Code applies `1` or `true` as well as `0` or `false`.

**How do I turn off telemetry to Anthropic or a feature?**
Set a variable such as `DISABLE_TELEMETRY` or `CLAUDE_CODE_DISABLE_BACKGROUND_TASKS` to `1` or `true`. Limits such as `BASH_MAX_TIMEOUT_MS` take a whole number.

**Can it enable the sandbox for Bash commands?**
It can't. **Allowed egress hosts**, a computer's managed settings, or a developer's settings turn the sandbox on. After that, the JSON's `sandbox.filesystem.denyRead`, `sandbox.filesystem.denyWrite`, and `sandbox.network.deniedDomains` lists apply, along with `false` for `sandbox.allowUnsandboxedCommands` and `sandbox.autoAllowBashIfSandboxed`.

**Which switches work when set to `true`?**
`allowManagedHooksOnly` and `disableAllHooks`, plus switches such as `disableWorkflows`, `disableBundledSkills`, `disableSkillShellExecution`, and `disableClaudeAiConnectors`.

**Can it add hooks or a status line?**
Yes. `hooks` and `statusLine` accept whatever `managed-settings.json` accepts. They require Claude Code 2.1.336 or later and apply only on computers that accept your organization's commands.